# How to recover a Claude Code session that has no saved transcript

Moving a Claude Code session to the background with `←` or `/background` lets it run without an interactive terminal of its own. Attaching to it later can produce this refusal:

```text
This session has no saved transcript — it was stopped before its first response finished. If it was backgrounded from another conversation, that one is still intact; `claude respawn <id>` starts this one fresh.
```

Two conditions lead here together. The session stopped before it ran a turn of its own, and Claude Code couldn't find the conversation that you moved it from. That leaves nothing to resume. The message also notes that an originating conversation, if there was one, is still intact.

## Step 1: Check whether the refusal is accurate

Ask whether the session finished a response. If it did and you run a version before v2.1.214, the saved conversation may have been missed: on those versions, an unreadable folder in `~/.claude/projects` could cause the transcript scan to miss it. Update to v2.1.214 or later, which tolerates unreadable folders while scanning.

## Step 2: Start the session fresh

When the session stopped before its first response finished, pick one of two routes.

From a shell, run the command that ends the message, replacing `<id>` with the ID shown there:

```bash
claude respawn <id>
```

From agent view, where background sessions are listed as rows, go to the stopped session's row and press `Enter` twice.

Both routes start the stopped session fresh.